Message Batches items that omit `prefix_mismatch_behavior` get lenient handling of invalid thinking blocks. An invalid block here is one that fails the prefix check of Claude's preserved thinking, for example because an earlier message was rewritten after Claude produced the block. Instead of returning the 400 error "The block is bound to a different conversation", the API drops such blocks from the item. There is an exception: on some models the API can let the invalid blocks through. To choose the behavior explicitly, put `block_binding` in the item's `params.thinking`; it is part of the `thinking-binding-controls-2026-08-01` beta.